**Letting a Python agent launch dynamic workflows**

The Agent SDK shows no interactive permission prompts, so tool calls follow the permission rules you configure. For an agent that should launch Claude Code dynamic workflows (background scripts that orchestrate subagents), the Claude Cookbook example from July 22, 2026 lists tools explicitly and includes the Workflow tool. It also sets the working directory, caps turns at 40 and loads no user or project settings. Non-interactive runs still auto-allow read-only commands outside the list and deny the rest. All of these settings go into `ClaudeAgentOptions`:

```python
def workflow_options() -> ClaudeAgentOptions:
    return ClaudeAgentOptions(
        cwd=str(WORKSPACE),  # working directory
        model=MODEL,         # session model
        allowed_tools=["Read", "Write", "Edit", "Glob", "Grep", "Workflow"],
        permission_mode="acceptEdits",
        max_turns=40,
        setting_sources=[],
    )
```